**Deployment checklist: one Claude C# application, several hosting platforms**

A team runs the same C# application against the Claude API directly, on Vertex, and on a Foundry deployment hosted on Azure. It uses web search, tool search and the memory tool through the Anthropic C# SDK. Check these items before each release.

1. **Client path.** All three tools are non-beta, so they belong on `client.Messages.*` with types from `Anthropic.Models.Messages`. The same path serves user profiles, Agent Skills, cache diagnostics, programmatic tool calling, vision, citations, search results, mid-conversation system messages, and request and response headers. Adding the advisor tool, context editing or task budgets means using `client.Beta.Messages.*` and the `Anthropic.Models.Beta.Messages` types.

2. **Web search variant.** This choice depends on both model and platform. `WebSearchTool20260318` has dynamic filtering and applies to Claude 4.6 and later models, including Fable and Mythos. Vertex, Azure-hosted Foundry deployments and older models take `WebSearchTool20250305` instead.

   ```csharp
   // Claude 4.6 and later, outside Vertex and Azure-hosted Foundry
   var webSearch = new ToolUnion(new WebSearchTool20260318());

   // Vertex, Azure-hosted Foundry, or an older model
   var olderWebSearch = new ToolUnion(new WebSearchTool20250305());
   ```

3. **Tool search initializer.** Confirm that `Type` is assigned. The class name alone is not enough, since the property must be set explicitly.

   ```csharp
   var toolSearch = new ToolUnion(new ToolSearchToolRegex20251119
   {
       Type = ToolSearchToolRegex20251119Type.ToolSearchToolRegex20251119
   });
   ```

4. **Memory tool.** Its declaration has no initializer: a `MemoryTool20250818` instance wrapped in `ToolUnion` and placed in `Tools`.

   ```csharp
   Tools = [new ToolUnion(new MemoryTool20250818())]
   ```